# Troubleshooting: fields missing or null in List User Activity rows

These entries apply to the Claude API's List User Activity endpoint, `GET /v1/organizations/analytics/users`, a beta organization analytics endpoint available on Claude Enterprise plans to API keys with the `read:analytics` scope.

**No row has `last_activity_date`.** This optional field normally gives the most recent UTC day, as YYYY-MM-DD, with counted activity inside the requested window. The response omits it for as long as last-activity reporting is not enabled for the organization. Its absence says nothing about whether users were active.

**No row has `rbac_group_id`.** The tagged RBAC group identifier (`rbac_group_...`, spelled as in the spend-limits API) appears only when the request grouped by that dimension. Add `group_by[]=rbac_group_id` to receive it. Filtering by a group is a different operation from grouping by one.

**`rbac_group_name` is null although `rbac_group_id` has a value.** Either the group was deleted or its display name could not be resolved. The name accompanies the ID only when name resolution is available. Keep joining and storing on `rbac_group_id`, which remains the stable key.

**`claude_tag_metrics` is absent.** Deployments that do not offer Claude Tag reporting leave this object out of the response. Where it is present, it has two counters, `active_day_count` and `active_message_count`.

**Claude Tag rows add up to less than expected.** The per-user object covers Claude Tag activity in Slack only for users who have linked a Claude account. Activity by Slack users without a linked account appears only in the `/summaries` Claude Tag counts, so the rows from List User Activity do not add up to those counts.